**Tool results and confirmations: when and in what order**

Tool results and confirmations are the client's answers to tool calls in a Claude Managed Agents (beta) session with async tools, where the agent continues while calls are open. They are accepted while the session is `running`, and their order is free, with one exception: a custom tool call that needs confirmation gets its confirmation before its result. Each answer should go out without waiting for further calls to appear, because the server can hold back a call until others have been answered.